`DefaultHttpxClient` and `DefaultAsyncHttpxClient` are the HTTP client classes that the Anthropic Python SDK for the Claude API provides for customizing its network layer, such as sending traffic through a proxy. The first is synchronous and the second is asynchronous. Either one is passed as the `http_client` argument, and both keep the SDK's default timeouts and connection limits in place. A raw `httpx2.Client` should not be used for this job, and a client from the `httpx` package should never be passed.

```python
from anthropic import Anthropic, DefaultHttpxClient

client = Anthropic(
    http_client=DefaultHttpxClient(proxy="http://my.test.proxy.example.com"),
)
```